**Q: We were about to merge two subagents with the single-agent-loop-kit, and it turns out our eval has no task for something the merge touches. Can we go ahead anyway?**

It depends on which kind of gap it is, but Claude stops and says so either way. Before merging, step 2 of Anthropic's single-agent-loop-kit has Claude check the pair's chains (agents that run in sequence) and read the "Break map" in `PLAN.md` for the rows this kind of change can cause. If a chain has no task, the task must exist before the change is made. If the gap is in the break map, it is the person's call, under the `SKILL.md` rule "No change without a task on its chains." The kit's reason: "A change measured on an eval that cannot see its chains has not been measured."